`bluesky-content-repurpose-calendar` is a planning skill included in Bluesky Posts Skills by Automations.app, a Claude marketplace plugin. It plans a balanced editorial calendar for Bluesky, drawing on assets that already exist and have been approved. The skill stops at the plan: it neither schedules posts nor publishes them, in keeping with the plugin's lack of any live Bluesky integration.